The `tools` array is compared by name when the Claude API runs its preserved-thinking prefix check, the test that the conversation before a replayed `thinking` block is unchanged. Each entry is matched to the entry of the same name, and position in the array carries no weight. Sending `get_weather` before `search_flights` on one request and after it on the next leaves earlier thinking blocks valid. This allowance covers reordering only: it holds when the tools themselves are the same as before.